**I called `client.beta.messages.thread(...)` in Python and got no reply from Claude. Did something fail?**

Nothing failed. That call only builds the SDK helper for message threads (the Messages API beta that briefly keeps a conversation server-side), and it sends no request. It accepts the same fields as a Messages request. Requests go out when you call `thread.send()`, one turn per call, and the reply text is in the `text` blocks of the response's `content`:

```python
client = anthropic.Anthropic()

thread = client.beta.messages.thread(
    model="claude-opus-5-6",
    max_tokens=1024,
    cache_control={"type": "ephemeral"},
    system="You are a travel assistant. Be concise.",
)

response = thread.send({"role": "user", "content": "Suggest a weekend trip."})

for block in response.content:
    if block.type == "text":
        print(block.text)
```

The helper adds the `message-threads-2026-08-12` beta header itself.